**How much of the Claude Code interface can a mod actually touch? I assumed mods only reacted to events in the background.**

Mods can do visible work as well. A Claude Code mod, which is a plugin whose code registers hooks, can draw interface pieces of its own: panes, a band above the prompt, buttons and text fields. It can also alter parts of the interface that Claude Code already draws, such as the spinner.

Those drawings can be interactive. A mod can respond to button presses and to input, and it can hold state from one redraw to the next and from one session to the next. A counter in a pane, for example, can rise when you press a button and show the same number after you restart Claude Code.